While tracking down suspect bushings from a bad run, a shipping supervisor finds most of them still in the building, but one carton went out last week. She asks whether so small a quantity changes anything.

Under the `ncr-writeup` skill in Anthropic's Claude for Manufacturing plugin, it does. The skill defines an escape as a nonconforming part that reached a customer. An escape is triggered the moment containment, the step that locates the suspect parts, places any suspect quantity at either of two locations: `at_customer` or `installed_at_customer`. Because any suspect quantity counts, her single carton is enough once it is placed at the customer. The timing matters since, according to the skill, an escape usually starts a contractual notification window, and Claude is told to draft the customer notification as the immediate next output.